Suppose a reviewer finds two experimental Claude API features in a codebase and wants to know which beta came out first. The names answer it. `managed-agents-2026-04-01` points to a release on April 1, 2026, and `agent-memory-2026-07-22` points to July 22, 2026, so the Claude Managed Agents beta is the earlier one. The information comes from the trailing `YYYY-MM-DD` segment, which marks when a beta was released. Beta names typically carry that segment under the `feature-name-YYYY-MM-DD` convention, and they must be sent exactly as documented.